**I'm new to this. How do I tell a company plugin from someone's personal one, and why are the installation fields sometimes empty?**

Check `owner` on the plugin object returned by the Claude Enterprise Plugins API. It takes one of two shapes, the second for a plugin in a member's personal marketplace:

```json
{"type": "organization"}
```

```json
{"type": "user", "user_id": "user_..."}
```

The empty fields follow from ownership. Installation settings control who can use an organization-owned plugin. For such a plugin, `organization_installation_preference` holds the organization-wide value, and `organization_installation_preference_inherited` tells you whether that value comes from the marketplace's default. A member-owned plugin returns `null` for both fields, so those nulls are expected.